# Monthly Claude API credits on the Team plan

Three Claude plans include monthly credits for the Claude API: Max, Ultra and Team. The API usage is never charged to the Claude plan itself.

The Team plan handles these credits at the level of the whole team. The credits for every seat are combined into a single monthly balance, called the pool. That pool has a ceiling of $500, so a team whose seats would otherwise add up to more still receives $500 for the month.

Up to that ceiling, the size of the pool depends on the seats in the plan. The amount is worked out again each time credits are deposited, using the seats that the plan has at that point. A seat added today therefore shows its effect in the next cycle's credits.

Consider a team made up of three Standard seats and two Premium seats, the two seat types in Anthropic's example. Its pool is $260 a month. If the team adds one more Premium seat, the following cycle's deposit becomes $360.

| Seats on the Team plan | Monthly API credit pool |
|---|---|
| 3 Standard, 2 Premium | $260 |
| 3 Standard, 3 Premium | $360, from the next cycle |

Both amounts in the table are below the $500 cap, so the cap does not reduce either one. A team that keeps adding seats should plan around $500 as the most that the pool can hold in monthly credits.